**Q: I'm new to a rates desk and have been asked to come up with curve trade ideas. Which part of the LSEG Financial Analytics Plugin should I look at?**

Start with `/analyze-swap-curve`. This command analyzes the swap curve with government and inflation overlays, and its purpose is curve trade ideas. The related domain knowledge is in the plugin's `swap-curve-strategy` skill, which covers swap curve construction, curve trades and real rate analysis. Both are part of the partner-built LSEG plugin in Anthropic's anthropics/financial-services repository, which notes that users are responsible for verifying outputs.